Another credential can take precedence in a Claude Code session and leave it without a claude.ai login usable for artifacts. That credential might be a Console key that an earlier `/login` saved, an `apiKeyHelper` setting, or `ANTHROPIC_API_KEY`. The order of the fix matters: take the credential away first, following the message's instructions, and run `/login` afterward. This applies when the credential is named in the error `Artifacts need a claude.ai login`.